Scattered `echo` statements surround every Claude request in a crossword-clue generator, because its author wants to watch what the Anthropic PHP SDK does during a local run. The prints clutter the code and get removed and re-added each week.

OpenTelemetry tracing in the Anthropic PHP SDK can replace them. A span is a timed record of one operation, and a tracer provider wired to a console exporter prints each SDK span in the terminal. Three classes build it:

```php
use OpenTelemetry\SDK\Trace\SpanExporter\ConsoleSpanExporterFactory;
use OpenTelemetry\SDK\Trace\SpanProcessor\SimpleSpanProcessor;
use OpenTelemetry\SDK\Trace\TracerProvider;

$tracerProvider = new TracerProvider(
    new SimpleSpanProcessor((new ConsoleSpanExporterFactory())->create()),
);
```

The factory's `create()` result is handed to `SimpleSpanProcessor`, and the processor is handed to `TracerProvider`. The author then registers this provider before the first Claude call that should be traced.